**Seeing `␛` or `\uXXXX` in text from an MCP server**

A `␛` symbol in a tool result, elicitation prompt or daemon error marks an ESC character in the text. The MCP Inspector's experimental `mcpdo` client swaps control characters for visible stand-ins whenever it prints for humans, which stops a server from rewriting the terminal. For JSON output the approach is escaping: control characters become `\uXXXX` sequences, and the parsed values remain the same. That escaped form is what `mcpdo --format json` produces.